**Setting a retention period for Chat, Cowork and Code in Claude Desktop**

Session retention in Claude Desktop is configured separately for each of three surfaces, each with its own integer setting. For Chat, the JSON path is `sessionRetention.chatDays` and the MDM key is `chatSessionRetentionDays`. Cowork uses `sessionRetention.coworkDays`, or `coworkSessionRetentionDays` in MDM. Code uses `sessionRetention.codeDays`, or `codeSessionRetentionDays` in MDM. The JSON paths serve non-MDM users and Bootstrap (remote configuration), while the MDM names go into a plist or the registry. All three first shipped with the release of 2026-09-10, version v1.52386.0.